**Q: My Zoom integration changes passwords, emails and user status, checks permissions, and uploads profile photos. Which granular scopes match those calls?**

Each call has its own scope in the granular OAuth scopes reference that ships with the partner-built Zoom plugin for Claude in anthropics/knowledge-work-plugins:

| Endpoint | Scope |
|---|---|
| Update a user's password | `user:update:password` |
| Update a user's email | `user:update:email` |
| Update user status | `user:update:status` |
| Get user permissions | `user:read:list_permissions` |
| Upload a user's profile picture | `user:write:profile_picture` |

All five are listed in three variants: the unsuffixed string shown above, one ending in `:admin`, and one ending in `:master`. User status is distinct from presence status, which uses `user:update:presence_status`.